**Pre-built workers stop short of Google Cloud**

Reusing `ant beta:worker`, or a worker helper from the Python, TypeScript or Go SDK, is not possible on Claude Models on Google Cloud (Anthropic managed), because those ready-made workers don't support the platform. Self-hosting Claude Managed Agents (beta) sandboxes there is still supported. It takes a worker of your own making, built on direct calls to the Environments Work endpoints.